An on-call engineer at a logistics firm wrote an alert that fires for any traced call whose status isn't OK. It now pages him every time the dispatch agent, built on Claude Managed Agents, finishes a job, although nothing has failed.

The trigger is the `anthropic.sessions.events.stream` span, which the Claude Python SDK's OpenTelemetry tracing (in beta) emits when code reads a session's events with `client.beta.sessions.events.stream`. A span is one timed step in a trace, and this one ends with status UNSET. An event stream has no natural end, so closing it is recorded as a cancel and not as a success.

He should expect UNSET on every `events.stream` span and change the rule to alert only on ERROR. Other SDK requests in the same session, such as `anthropic.sessions.create` and `anthropic.sessions.events.send`, show OK when they succeed.